**Q: I've been wiring up MCP servers for months, and now everyone is talking about Agent Skills. Skills are basically the replacement for MCP, right?**

No. Anthropic says the two solve different problems. MCP servers connect an agent to external tools and data. Agent Skills, which are folders of instructions, scripts and resources built around a SKILL.md file, give the agent the procedural knowledge to use those connections well.

Anthropic describes them as working together naturally. Its example is a competitive analysis skill that might coordinate web search, internal databases reached via MCP, Slack message history and Notion pages, and synthesize a comprehensive report from them. In that arrangement MCP supplies the access to the databases, and the skill supplies the method for pulling the material together.